Kate Hostetler's team at Miro requires Claude to add a link showing where each claim came from, whether that is a Slack message, a doc or a webpage. Hostetler, a Senior Product Marketing Manager, explained the rule in Anthropic's Q&A about Claude Cowork: anything that makes a factual claim has to trace back to a real source. She added that "a human still owns the final call on anything external," and that making everything checkable matters more as more people build.